Before building anything larger, a systems administrator named Pavel wants to prove from his terminal that he can retrieve one file Claude created with a tool during a chat. He would rather not set up a project for a single test.

One curl command against the Compliance API does the job:

```bash
curl https://api.anthropic.com/v1/compliance/apps/chats/generated-files/$CLAUDE_GEN_FILE_ID/content \
    -H 'anthropic-version: 2026-10-21' \
    -H "Authorization: Bearer $ANTHROPIC_COMPLIANCE_API_KEY"
```

Pavel sets two shell variables first. `ANTHROPIC_COMPLIANCE_API_KEY` holds his Compliance API key. `CLAUDE_GEN_FILE_ID` holds the generated-file id, such as `claude_gen_file_abc123`, taken from `chat_messages[].generated_files[].id` in the response of `GET /v1/compliance/apps/chats/{claude_chat_id}/messages`. The call is a GET request, and it returns the file's binary content.